**A comparison task that needs many searches**

Asking Claude to compare a dozen products with web search can use up the iterations that the Claude Messages API grants to its server-side sampling loop. One request gets 10 by default. On reaching the limit, the API returns the turn in a paused state that the application has to continue. An agent loop that offers server tools should be ready for this outcome, which it recognizes by `stop_reason: "pause_turn"`.